# A briefing for Owners: your part in an MCP tunnel launch

If you are an Owner or Primary Owner of a Claude Enterprise organization, an engineer who has deployed an MCP tunnel to Kubernetes will ask you to add custom connectors. A connector is what makes an MCP server behind the tunnel available to members in claude.ai.

Adding it is your step, and it needs no cluster work. The engineer handles the Kubernetes logs. Afterward a member of the organization clicks **Connect**, signs in, and asks Claude to use one of the connector's tools.

**Wait until you have these from the engineer**

1. The URL of the connector.
2. The authentication settings that you should pick.
3. An OAuth client ID, when one exists.

**Then, in claude.ai**

Open **Organization settings > Connectors**. The button reads **Add** or **Add connector**. Choose the custom connector option, and answer **Web** if a type is requested. Paste the URL, confirm the name or type one, and set authentication as the engineer specified. Finish with **Add**, without turning on **Tunnel OAuth configuration**.

**When these steps are the wrong ones**

Ask the engineer about the OAuth authorization server that members sign in through. If it is inside your network, or its source-IP allowlist blocks Anthropic, two cases replace the steps above:

- The authorization server has no route on the tunnel. The procedure to follow is setting up OAuth sign-in.
- It has a route but no split metadata. The procedure to follow is setting the **Tunnel OAuth configuration**.

In the remaining case, a route with split metadata, the steps above do apply once the engineer has confirmed that the MCP server's OAuth metadata lists the route's hostname.